**What should the process supervisor do for production runners?**

*We're taking Claude Code self-hosted runners to production. What restart behavior should our supervisor have?*

Configure the supervisor, meaning whatever launches and relaunches the runner process, to do three things:

* Restart the runner whenever it exits.
* Wait longer between restarts when the runner keeps exiting right after it starts.
* Tell someone when that keeps happening, since a failed start needs a person to read the output and fix the cause.

For production, also have it restart the runner on a fresh disk, in a new container or VM. On-demand runners are the exception to restarting, because their work order is single-use. Claude Code self-hosted environments are in public beta on Team and Enterprise plans.